**Still signed in after uninstalling the Claude Code VS Code extension**

Your saved login survives an uninstall of the Claude Code VS Code extension, and the Claude Code CLI uses that login too. Before clearing it, note that saved MCP server logins and plugin secrets are lost along with it. While the extension is still installed, you can sign out from its prompt box by typing `/logout`. The other route works before or after the uninstall but needs the standalone CLI: run `claude auth logout`.